**What string identifies Opus 4.5 on the Claude API? I've seen one with a date and one without.**

Both refer to Claude Opus 4.5 on the Claude API. The dated one is the model ID, and the shorter one is its alias:

```
Model ID: claude-opus-4-5-20251101
Alias:    claude-opus-4-5
```

Write the version with hyphens, as `4-5`. The date suffix in the ID is `20251101`, even though the model's release date was November 24, 2025, so don't build the string from the release date. Some other platforms, such as Amazon Bedrock, use a different ID format for the same model. Claude Opus 4.5 is deprecated and retires on January 22, 2027, with Claude Opus 5.6 as its recommended replacement.